Approval from Anthropic, and not your own check, makes a customer eligible for zero data retention (ZDR) on Amazon Bedrock in one situation: Anthropic has told you that your customers apply to it directly. Your part on Bedrock is then to give every such customer an enrollment link and look for the approval. Any company on Claude that received this instruction sets aside the usual steps for offering ZDR and uses the process named "Let end customers apply for zero data retention".